**I've built config tools before that just spit out a list of settings at the end. What does Anthropic's playground skill expect the generated prompt to look like instead?**

In the playground skill of the claude-plugins-official repository, the prompt output at the bottom of a playground must read as a natural-language instruction, not a value dump. It mentions only the choices that differ from the defaults. It also includes enough context that someone can act on it without seeing the playground, since the user pastes it back into Claude. The text updates live as controls change. Alongside it, a copy button puts the prompt on the clipboard and shows brief "Copied!" feedback.